Before a server can receive Zoom webhooks, three things need to be in place: Event Subscriptions must be enabled on a Zoom app, an endpoint must be available over HTTPS to take the incoming requests, and a webhook secret token must be on hand so the requests can be verified. This checklist comes from `setup-zoom-webhooks`, a skill in the partner-built Zoom plugin for Claude in anthropics/knowledge-work-plugins. Anyone who also needs OAuth set up is pointed from there to a separate skill, `zoom-oauth`.